An engineer at a tax-preparation service sends an Admin API request naming a Google Cloud Storage bucket, gets a success response, and finds nothing new in the Google Cloud project. Nothing has gone wrong.

The request belongs to customer-owned storage, part of Enterprise Frontier Safeguards (EFS, in beta) on Claude Platform, which keeps a workspace's Sealed Safety Data in a bucket in your own cloud account. Registering a bucket creates an External Storage, meaning Anthropic's record of the bucket. The Claude Console shows that same record as a storage destination. No Google Cloud resource is made at this point.

Registration tells Anthropic which bucket you plan to use, so the Claude Console can fill in your Terraform commands. The bucket appears when the engineer downloads the Terraform file from the Console and applies it.